**What could this speedup cost me?**

Before adopting a change that makes a Claude API application faster, name the thing it might damage. If the aim is to leave the model's capability untouched, the change is a request or display setting. If the model will now read different input or write different output, it is a loop or output change. If the seconds are bought with money, capability or answers, it is a tradeoff. These are the three kinds of latency lever, and none skips the eval.